# Decision guide: letting work happen outside the sandbox (Python Agent SDK)

A command sandbox configured through the Python Agent SDK's `SandboxSettings` has several exits. They differ in who makes the decision.

**You already know which commands must bypass the sandbox.** List them in `excludedCommands`, a `list[str]` that is empty by default. An entry such as `"docker *"` makes those commands skip sandbox restrictions. They run unsandboxed automatically, and the model takes no part in the choice.

**You want the model to ask when it needs an exit.** Leave `allowUnsandboxedCommands` at its default of `True`. The model can then set `dangerouslyDisableSandbox` in its tool input, and the request falls back to the permissions system. To withhold that ability from the model, set the key to `False`.

**A sandboxed process needs a system service.** The `allowUnixSockets` network option, which is macOS only, names Unix socket paths that processes may access. Treat it as an exit too, because some services behind those sockets reach beyond the sandbox. Allowing `/var/run/docker.sock` amounts to full access to the host system by way of the Docker API, which bypasses the isolation. Allow a socket only when it is strictly necessary and its security implications are understood.

**You chose no exit at all.** One remains by default. In the Python SDK, an enabled sandbox that fails its startup check leaves commands running unsandboxed, with a warning on stderr as the only notice. The TypeScript SDK differs, since its `failIfUnavailable` default is `true`. Adding `"failIfUnavailable": True` makes the Python SDK stop instead.

```python
sandbox_settings = {
    "enabled": True,
    "excludedCommands": ["docker *"],
    "allowUnsandboxedCommands": False,
    "failIfUnavailable": True,
}
```